Claude Enterprise user management, released in beta through the Admin API on July 14, 2026 for all Claude Enterprise (claude.ai) organizations, split its requests into two sets. Member and invite requests took no beta header: listing members, looking them up by email address, changing a role, removing members, and sending or withdrawing invites. Managing groups and their membership, and reading custom roles, required this header:

```http
anthropic-beta: ce-user-management-2026-07-13
```